An infusion unit manager reviewing a draft protocol asks where it says whom to call at 3 a.m. and whether her unit needs overnight observation capacity.

In protocols drafted by Anthropic's clinical-trial-protocol skill (anthropics/healthcare repository), that material belongs in Section 10.13, Additional Considerations. It holds study-specific operational details not covered elsewhere, such as biospecimen handling, imaging core lab procedures or centralized assessments. If applicable, it sets out emergency procedures: 24/7 contact information for the study team, emergency unblinding procedures, and management of medical emergencies related to the intervention. It also specifies any special equipment, facilities or certifications the study requires.

The skill's own example of a facility requirement is close to her question: "Sites must have capability for 24-hour monitoring for first infusion". She would check Section 10.13 for both the contact details and any such requirement.